**Timeline: Code with Claude: Extended San Francisco, May 7, 2026**

This Anthropic event in San Francisco, CA, was reserved for independent developers and early-stage founders, and combined founder stories, builder deep-dives and laptops-open workshops from the Applied AI team. The agenda included these items, in Pacific Time.

- **8:00–9:00 AM:** Check-in and breakfast.
- **9:30–9:45 AM:** Community general session with Boris Cherny, Anthropic's Head of Claude Code.
- **10:00–10:30 AM:** "Do agents dream of data models?" (Caitlin Colgrove, Hex) and "Claude and Sol the trophy tomato" (Martin DeVido, AutonCorp).
- **10:00–10:45 AM:** Workshop, "How we Claude Code" (Thariq Shihipar, Anthropic).
- **11:00–11:45 AM:** Workshop, "Ship your first Managed Agent" (Gagan Bhat, Anthropic).
- **11:30 AM–12:00 PM:** "Building AI-native: What three founders bet on and what they'd change," with Varun Anand (Clay), Madhav Jha (Emergent), Shain Noor (CFO Silvia, ProCap Financial) and Lauren Reeder (Sequoia Capital); also "Evals for subjective, stateful agents" (Yikai Zhu and Ajay Arasanipalai, Descript).
- **12:00–12:45 PM:** Workshop, "Agents that remember" (Tina Vachovsky, Anthropic).
- **12:30–2:00 PM:** Lunch.
- **3:35–4:05 PM:** "Claude & the self-driving company" (Nicolai Ouporov, Fleet AI).
- **4:00–6:00 PM:** Closing reception.

Demos and office hours were scheduled to run all day alongside these sessions. A demo could be visited between sessions on a drop-in basis, whereas office hours needed an advance sign-up.